Before approving a change for her logistics company's Claude Team plan, Ingrid, the controller, wants to know what happens when someone runs past their included usage, and whether she can cap the bill.

The change is Unified Claude, which joins chat and Claude Cowork in one conversation; its code and file tasks can consume more of a member's seat allowance than a quick chat. Billing beyond that allowance depends on one condition: whether the organization has turned on usage credits. If it has, work past a member's allowance is billed at standard rates, up to any organization-wide spend limit the organization has set. That limit is configured in Organization settings > Usage. Per-member limits are also available, though only for some organizations. Ingrid can check whether usage credits are on and set an organization-wide spend limit in Organization settings > Usage.